**Can something sitting between Anthropic and our proxy interfere, even without decrypting?** MCP tunnel, Claude Enterprise.

It can, in two ways. A system in that position can drop traffic, and it can send its own requests to your proxy. Anthropic restricts access to the tunnel, which stops callers on the internet, but injection by a system between Anthropic and your proxy remains possible despite that restriction. The tunnel's TLS session encrypts requests on their way from Anthropic to the proxy. It doesn't prove that a given request came from Anthropic. For that reason each MCP server must authenticate its own callers, which is why you require OAuth on all of them.